**We moved Claude apps gateway from Fargate to EKS, and I assumed the logs would keep showing up in CloudWatch. Nothing's there. Did we break something?**

Probably not: this is the default on Amazon EKS. Claude apps gateway writes audit events and operational logs to stderr, and on ECS Fargate the `awslogs` driver ships them for you. EKS pod logs have no such default route to CloudWatch.

You have two ways to fix it:

- Install the Amazon CloudWatch Observability add-on and turn on its container log capture.
- Run a Fluent Bit DaemonSet.

Do this promptly. Until one of them is in place, the gateway's audit trail is lost.